A project in Claude Cowork can be created from the working folder used for sprint retros, the folder that holds the retro template, the running action-items list and last sprint's retro. Creating the project makes team conventions persist from one sprint to the next. The team's definition of "shipped" carries over every cycle, and so does its style of discussion prompts.